An engineer inherits a Claude-powered tool that sorts maintenance requests for apartment buildings. In the repo she finds an old folder of test requests with correct answers attached, and she is tempted to run it and trust the score.

Claude's `/claude-api build-eval` workflow puts an audit before that. The cases get read, then three parts are checked: the cases, the runner (the script that feeds inputs to the app) and the grader (the code or method that scores outputs). Findings are reported before anyone decides how much to reuse.

Two questions go directly to the app's owner and are not inferred from the files. First, are the inputs still representative of real traffic? Second, where did the expected outputs come from: written by a human, verified by a human, or produced by a model? If a model produced them, the owner needs to say which one.